# Troubleshooting: a link to an MCP extension specification no longer resolves

**Symptom.** A bookmark or README link to the specification of the Model Context Protocol (MCP) extension in `ext-skills`, `ext-tasks` or `ext-server-card` is broken, while the repository itself is still at its usual URL.

**Cause.** SEP-3392 (Extension Lifecycle), a Final MCP process proposal created 2026-09-25, assigns each extension a maturity stage and shows that stage in a directory name. It classifies these three extensions as Beta and moves their specifications to `specification/beta/`. GitHub does not redirect a moved path, so links to the old locations on the default branch break. The `ext-skills` case can surprise readers, because its specification used to sit in `specification/stable/`, where "stable" meant the released revision.

**Where to look.**

| Repository | Stage | Specification directory |
| - | - | - |
| `ext-skills`, `ext-tasks`, `ext-server-card` | Beta | `specification/beta/` |
| `ext-apps`, `ext-auth` | Stable | `specification/stable/` |

**Fix.** Update the link to the stage directory. A link to a tag or commit does not break, and the extensions page on the MCP website is the stable entry point.

**What needs no fix.** The three Beta extensions keep their identifiers and wire behavior. Dependencies are safe as well: SEP-3392 renames no repository, so package names, module paths and repository URLs are the same, and existing Experimental repositories are not touched. For `ext-apps` and `ext-auth`, changes to the published specifications wait for a core protocol revision from Final onward.

**Trusting the new path.** The directory is a reliable stage signal. A Core Maintainer must approve the pull request that places an extension in `specification/beta/` or `specification/stable/`, which stops an extension from displaying a stage that no SEP granted.